**The OpenSSL command for the "Your own CA" tunnel option**

The "Your own CA" option of a Claude Enterprise MCP tunnel starts with a certificate authority made for that tunnel alone. Run this in a new, empty directory, then add the CA to the tunnel with an Owner. Never deploy your company CA: anyone who can read `data/` (Docker Compose) or the namespace's Secrets (Kubernetes) can read the CA key.

```bash
(umask 077; openssl req -x509 -newkey ec -pkeyopt ec_paramgen_curve:secp384r1 \
  -pkeyopt ec_param_enc:named_curve -nodes -sha384 -days 1825 -keyout ca.key -out ca.crt \
  -config <(printf '%s\n' '[req]' prompt=no distinguished_name=dn x509_extensions=ca \
    '[dn]' 'CN=MCP Tunnel CA' '[ca]' basicConstraints=critical,CA:TRUE,pathlen:0 \
    keyUsage=critical,keyCertSign,cRLSign subjectKeyIdentifier=hash))
```